To see a listing of files, a Go program sends GET /v1/files, and the Anthropic Go SDK (anthropic-sdk-go) hands back a `*pagination.PageCursor[anthropic.FileMetadata]` from `client.Files.List`. To remove one file by ID, the program sends DELETE /v1/files/{file_id} and receives an `*anthropic.DeletedFile` from `client.Files.Delete`. An `error` accompanies either result as the second return value.

```go
// params is an anthropic.FileListParams
page, err := client.Files.List(ctx, params)

// fileID is a string; body is an anthropic.FileDeleteParams
deleted, err := client.Files.Delete(ctx, fileID, body)
```